**Exercise: accepted risk or automatic lapse?**

Three Security posture activities from the Claude Platform Compliance API Activity Feed are stored in your security information and event management (SIEM) system. All have the type `org_security_control_attestation_updated`, which all five of Anthropic's sample attestation rules read. Two of those rules are in play.

Rule 1, a risk was accepted:

```sql
type == "org_security_control_attestation_updated"
AND status == "accepted_risk"
AND actor.type != "system_actor"
```

Rule 2, an attestation ended automatically:

```sql
type == "org_security_control_attestation_updated"
AND action == "lapsed"
```

| Activity | `status` | `action` | `actor.type` |
|---|---|---|---|
| A | `accepted_risk` | not `lapsed` | `user_actor` |
| B | `accepted_risk` | `lapsed` | `system_actor` |
| C | `control_failed` | `lapsed` | `system_actor` |

Which rule does each activity fire?

**A fires Rule 1.** A person accepted the risk of not meeting a security control, and the alert lets a second person review that decision.

**B fires Rule 2 only.** Its `status` still reads `accepted_risk`, because an automatic change keeps the status, but nobody accepted anything. The `system_actor` clause exists for this case.

**C fires Rule 2 only.** As with B, the control's check result or current value now differs from the one the attestation was saved on. A lapse does not mean that the end date (`review_date`) passed. Review the control that the activity names, and bear in mind that a `lapsed` activity can come late.

Follow-up question: could Rule 1 exclude automatic changes by matching a known `actor.service` value? It should not. New values can appear in these fields, so `actor.type` is the field that identifies an automatic change.